Midway through most afternoons, Amara's AWS single sign-on session lapses and Claude Code stops reaching Amazon Bedrock. She opens a second terminal, signs in again, and goes back to her data pipeline.

The `awsAuthRefresh` setting lets Claude Code run that sign-in command for her. It runs your own command, such as `aws sso login`, to refresh the credentials in your `.aws` directory when the ones Claude Code has for Bedrock stop working:

```json
{
  "awsAuthRefresh": "aws sso login --profile myprofile"
}
```

Claude Code first checks the current credentials against STS. Only when that check fails does it run the command, and afterward it reads the refreshed `.aws` directory. While Amara's credentials pass the check, the command stays idle.